A developer cleaning up a retrieval-augmented generation (RAG) integration written in July 2025 may find a beta header that was added to get source-attributed citations from Claude. On the Claude API and on Vertex AI, the requirement for it ended on August 8, 2025, the day the underlying feature left beta there. The header in question is `search-results-2025-06-09`, and the feature it once enabled is search result content blocks.